**Q: I have some long project documents that I'd like Claude to be able to search later. I assumed the CoSens plugin stores those with memory_write. Is that correct?**

No, long files go through a different tool. The CoSens plugin's document skill tells Claude to upload authorized long files and documents to cosens with `document_upload`, so that they become searchable memory. The skill's description carries a condition: it covers files and documents that are authorized. The `memory_write` tool that you had in mind belongs to another CoSens skill, remember, which is for short, confirmed-durable preferences, decisions, conventions and summaries.